The known-systems registry is a table in `known-systems.md`, part of the `custom-connector` skill of the Claude for Manufacturing plugin, that gives each common plant system a current access tier. It describes itself as "a starting point, not an answer." The table never replaces the Tier 1 and Tier 2 search laid out in `access-ladder.md`; if that search turns up a vendor or community MCP (Model Context Protocol) server, the finding outranks the tier in the table. An entry marked "Tier 2 seen" names a candidate to evaluate, not one to trust.